"Pick the control that matches the question" is one of the common measurement traps listed for the `incident-investigate` skill in Anthropic's claude-tag-oncall plugin. A control here is the baseline that a reading is compared against. For "is this level unusual?" the checklist says to compare with the same hour on previous same-weekdays, because traffic has a daily and weekly shape and 09:00 Monday vs 08:00 Monday proves nothing. For "when did it start?" the right control is the minutes just before onset, since that is where the step shows.